An eval's noise floor (the half-width of the paired-difference 95% confidence interval on the target metric) becomes useful when set beside two other quantities. The first is headroom, defined as ceiling minus baseline. The second is the smallest improvement that would actually be shipped on. Exceeding either of them is enough to make the eval too coarse for the decision, and an eval of a Claude API application in that state needs more signal.